Image transcoding, code execution and other endpoint processing for a Claude Platform workspace happen in the same geography that holds the workspace's stored data. That geography is fixed during workspace creation and stays as it is for the life of the workspace. Today there is one option, `"us"`. The data residency setting behind this is called workspace geo, and it is separate from the `inference_geo` API parameter that decides where model inference runs.